**Building a trip planner on the Claude API. Will Claude just know today's weather and what's in my bookings table?**

It won't know either without a tool. Today's weather is fresh data outside Claude's training data, and your bookings table is specific to your system. Anything in either category, including current prices or the contents of a database, needs a tool to fetch it. For the bookings, write a user-defined tool: you supply the schema, Claude emits a `tool_use` block with arguments, your code runs the query, and you send the rows back in a `tool_result` block. For the weather, a similar tool can make an HTTP call to a weather service you use. Claude then works from the values the tools returned.